**Can we run Claude Desktop on 3P on our Windows VDI pools? The desktops get wiped at sign-out, if that matters.**

It depends on your hosting platform. On virtual desktop infrastructure, Windows is itself running inside a virtual machine. The virtual machine that Claude Desktop on third-party (3P) uses for tasks therefore starts only if the platform exposes nested virtualization to the virtual machine that runs Windows. To find out, run the readiness check, a standalone program that tests whether a device can run Claude's virtual machine, on one desktop from each pool. The wipe does matter: on desktops that reset when users sign out, you should also keep each user's Windows profile.